Twenty lines of a fitness-coaching app do nothing but read each field of Claude's reply once, discarding the results. The author wrote them so that a badly shaped reply would fail early, before the workout plan reaches the screen.

One method in the Anthropic Java SDK replaces that block. Calling `validate()` on the response checks upfront that it is completely well-typed:

```java
import com.anthropic.models.messages.Message;
import com.anthropic.models.messages.MessageCreateParams;
import com.anthropic.models.messages.Model;

MessageCreateParams params = MessageCreateParams.builder()
    .maxTokens(1024L)
    .addUserMessage("Suggest a 20-minute stretching routine")
    .model(Model.CLAUDE_OPUS_5_6)
    .build();

Message message = client.messages().create(params).validate();
```

The explicit call matters because the SDK is lenient by default. Without it, a response that doesn't match the expected type produces no exception until code directly accesses the affected property, and at that point the SDK throws `AnthropicInvalidDataException`. The call chains onto `create()` and the result is still assigned to a `Message`.